**Q: Which events tell me about the Managed Agents session itself, like it going idle or hitting an error?**

Look for the `session.` prefix. Managed Agents sessions, in beta on the Claude API, have twelve such event types.

Four name a session status: `session.status_running`, `session.status_idle`, `session.status_rescheduled` and `session.status_terminated`.

Five concern threads: `session.thread_created`, `session.thread_status_running`, `session.thread_status_idle`, `session.thread_status_rescheduled` and `session.thread_status_terminated`.

The remaining three are `session.error`, `session.updated` and `session.usage`.

You can retrieve any of these from the List Events endpoint by passing the type in the `types[]` query parameter. For errors only:

```
GET /v1/sessions/{session_id}/events?types[]=session.error
```